Once a week, a real-estate portal has Claude rewrite its listings in one large job. A scheduler submits the job, an on-call engineer sometimes has to stop it, and a cleanup script removes old ones. The developer wants each role limited to its own step. Claude Platform on AWS splits batch processing into five IAM actions under `aws-external-anthropic`. The scheduler gets `CreateBatchInference`, which authorizes `POST /v1/messages/batches`. To find a job and halt it, the engineer needs `ListBatchInferences` (`GET /v1/messages/batches`) and `CancelBatchInference` (`POST /v1/messages/batches/{id}/cancel`). The cleanup script relies on `DeleteBatchInference` for `DELETE /v1/messages/batches/{id}`. The fifth action, `GetBatchInference`, reads a single batch; it authorizes both the batch's metadata and the download of its results.